**Why `/ship` may skip its commit and push in VS Code or the Desktop app**

In the Desktop app and VS Code, Claude Code's `/ship` can leave out its commit and push when the repository or your organization has a certain kind of hook on shell commands. When `/ship` does commit and push, neither tool hooks nor auto mode's check runs for those steps. Both are also bypassed during a `/ship` or `/steward` watch, the continuing pull request work, by the `git`, `glab` and `gh` commands that Claude Code itself issues outside the sandbox, such as reading the pull request. The hooks that can cause the skip are `PermissionRequest` and `PreToolUse`.